Pasting a key into a PHP file to try Claude Managed Agents on a laptop is the habit Anthropic advises against: the key should not be hardcoded. Passing one explicitly, as in `new Client(apiKey: 'your-api-key')`, is kept for the case where the program must inject one specific key. For everyday local development, set `ANTHROPIC_API_KEY` or `ANTHROPIC_AUTH_TOKEN`, or sign in with `ant auth login`, and let the Anthropic PHP SDK find the credentials through the argument-free `new Client()`.

```php
use Anthropic\Client;

$client = new Client();
```